Noor manages a product team and relies on an automated overnight digest of pull requests. This morning it is missing. She clicks around for a transcript of what went wrong and can't find one.

The digest comes from a Claude Code cloud scheduled task, a saved prompt that runs automatically in the cloud (research preview). Its **History** says "The last run failed." A run with that warning has no session to open, so there is nothing for Noor to look through. She can click **Run now** to try again, or wait for the next run.

The same two options apply to another warning: "The last run didn't start because of a problem that's usually temporary." Since Noor wants the digest before her morning meeting, she clicks **Run now**. Either warning clears once a later run starts.